Diego is a field technician at a company that uses Claude for Work. Before opening Claude on a job site, he has a habit of switching off GPS and Bluetooth, assuming that Anthropic would otherwise pinpoint the building he is standing in.

The habit isn't needed for that purpose. Anthropic currently does not collect precise location data from its users. Precise data here means location inferred from sources such as GPS, Wifi or Bluetooth.

What Anthropic does use on its commercial products is coarse-grained location. Features like web search may rely on his IP address to estimate a city or region, and Diego can disable that in his settings. Separately, IP address and other signals are used to infer a country or region for security and anti-abuse, and that use cannot be toggled off.